**What ships in the archive and what you bring: self-hosted Claude Managed Agents on Kubernetes**

Anthropic's release archive contains two Helm charts that run the full stack on a cluster. One, `cma-server`, applies the database schema and runs two servers behind a Service in the namespace `cma-server`. The other, `cma-sandboxes`, works in the namespace `cma`. Its dispatcher polls the server for work and gives each session a separate sandbox pod, inside which a worker executes the agent's shell and file tools.

Three things come from you.

**The database.** Your PostgreSQL database remains outside both charts.

**The container images.** You build them from the extracted archive's top directory. For the server:

```bash
docker buildx build --platform "$PLATFORM" -f kubernetes/server/Dockerfile -t "$REGISTRY/cma-server-image:$TAG" --push .
```

Here `PLATFORM` is the architecture of your nodes, for example `linux/amd64`, `REGISTRY` is your registry, and `TAG` is the release version. The `cma-dispatcher` image follows the same pattern with `-f kubernetes/dispatcher/Dockerfile`. The `cma-sandbox` image is the exception: its command omits `-f` and names `kubernetes/sandbox` as the build context.

**Model access.** The server needs a Claude API key for model calls, unless you use another inference provider. You paste the key into `secrets.env` as `UPSTREAM_KEY`, with the file's mode set by `chmod 600`, and then copy it into the cluster:

```bash
source secrets.env
kubectl -n cma-server create secret generic cma-server-upstream --from-env-file=/dev/stdin <<EOF
ANTHROPIC_API_KEY=$UPSTREAM_KEY
EOF
```

Delete `secrets.env` after the server's Secrets have been created.